Getting data into a Claude Managed Agents session and getting results back out both go through one interface. On the way in, a developer uploads a file so that it can serve as a session resource. On the way out, the developer downloads what the agent saved in the `/mnt/session/outputs/` directory. The interface for both directions is the Files API, reached at `/v1/files` over HTTP or through `client.beta.files` in the SDK.